While wiring up a market dashboard, Mei-Ling planned to answer each tool lookup from Claude by copying the complete JSON schema of every match into the result. She wants to know whether there is a shorter shape.

The client-side pattern in the Claude Cookbook recipe "Tool search with embeddings" (November 24, 2025) uses one. Its Python handler for a `tool_search` call, the call Claude makes to discover tools, returns `tool_reference` content blocks instead of full tool definitions. Each block has a type and the name of a discovered tool:

```python
{"type": "tool_reference", "tool_name": "get_stock_price"}
```

The handler produces one block per match. For the test query "stock market data" with `top_k=3`, it returned three references, naming `get_stock_price`, `get_market_news` and `calculate_compound_interest`. Mei-Ling should build the same list, using the key `tool_name` and taking its value from each matching tool's `name`.